One reworded sentence or one swapped image in a cached prompt segment is enough to stop a Claude API request from reading that cached segment. The comparison covers everything from the start of the prompt through the block that carries `cache_control`, and a near match does not count. Developers chasing a miss should therefore confirm that the cached content has not changed between calls and that explicit `cache_control` markers have not moved. Prompt caching calls this 100 percent requirement exact matching.